"We were approved last week, so why hasn't anything changed for my analysts?" Tomás, an IT manager, had applied to an Anthropic verification program through the Verification Portal, received approval, and told his team to expect access the same day.

Approval is only part of the process. When Anthropic approves an application to a verification program, such as the Cyber Verification Program (CVP), it issues a "program" or "grant" to the organization as a whole. Nobody can use that grant until the organization assigns it to a group of its own people. Tomás's company is on a Claude Enterprise plan, where the assignment happens through a custom role: an Owner or Primary Owner adds the grant to a role and assigns the role to groups of members. For some programs Anthropic creates the role, and the organization only assigns its groups to it.